To reproduce the summary line of the Security posture page (how many controls passed, and how many the page counts), a developer has to tally the entries, since the API supplies no score or count of any kind. Set aside everything rated `descriptive` and everything with the `status` value `attestation_not_enabled`. What remains, rated `passed`, `failed`, or `not_attested`, makes up the total, and the entries rated `passed` give the passed figure. The entries come from the `controls` array that the Compliance API returns for `GET /v1/compliance/organizations/{organization_id}/security_posture`.